**Q: My Python Agent SDK app uses subagents, and permission requests all land in one callback. How can I tell which tool call a request belongs to, and whether the main agent or a subagent made it?**

Two fields on `ToolPermissionContext`, the `context` argument of your `can_use_tool` callback, answer this. `tool_use_id` identifies the specific tool call that the prompt is for. Its type is `str | None`, but it is always populated when the Python Agent SDK delivers it to `can_use_tool`. `agent_id` holds the subagent's ID when a subagent originated the call, and it is `None` for the main agent.

```python
async def can_use_tool(tool_name, input_data, context):
    origin = context.agent_id or "main agent"
    print(f"{origin} requests {tool_name} ({context.tool_use_id})")
    return PermissionResultDeny(message="Not approved")
```